A newly licensed private pilot already uses Claude for everyday questions and wonders whether it can also help with the homework before a weekend flight: what an unfamiliar airfield is like, what it charges, and what other pilots say about it. The Claude marketplace lists a plugin for this purpose, called Airfield Directory. It is aimed at general aviation (GA) pilots and provides airfield reports, fees and aviation data. The listing sums it up as "Airfield Reports, fees and aviation data for GA Pilots" and describes it as an "AI co-pilot for flight planning." To start using it, the pilot opens the Airfield Directory page in the Claude marketplace, at claude.com/marketplace/plugins/airfield-directory, and selects Add to Claude.